Re-enable a setting, contact Anthropic, or change a parameter: these three remedies belong to one error in signing in with Claude (beta). A public client, which sends no client assertion, switches to `token` if it gave the revocation endpoint `user_profile_id` or `connection_id`. An app whose **Offline access** was disabled after a person approved an `offline_access` request turns it on again and resubmits the still-unspent code before expiry. Code exchanges refused for other reasons go to the Anthropic account team. The error in each case is `unauthorized_client`.